**Odd one: I found an entry in our Access Transparency transparency log that wasn't on the Activity Feed yet. Is something broken, or did the log leak it early?**

Neither. Anthropic writes an event to the transparency log (beta, read through the Claude Compliance API) first and serves it on the Activity Feed afterward. That ordering leaves a brief window in which the entry is in the log but absent from the feed, and your verifier should not count it as a discrepancy.

Nothing is disclosed ahead of time, because an event joins the log only after it becomes eligible to be served. As for overall timing, expect Access Transparency events on the Activity Feed within 2 business days of the access they describe.